A developer building a news-archive reader wants to highlight the evidence for each answer. Some claims rest on one line of an article and others on a whole paragraph, so she wonders whether she must upload every article twice, split at two different sizes.

One upload as plain text is enough with citations on the Claude API. The API divides document contents into pieces, a step called chunking, and the chunk defines the minimum granularity of a citation. With sentence chunking, Claude can cite a single sentence or chain multiple consecutive sentences to cite a paragraph or longer passage. The chunk is a lower limit on citation size, and longer spans are built from neighboring chunks. Plain text and PDF documents get sentence chunking automatically once she sets `citations.enabled=true` on each article.